**Q: We just added Claude Tag to Slack. Do people have to @-mention it every time, or will it jump in by itself?**

A mention guarantees a reply wherever Claude Tag (Claude working in your team's Slack) is on, but it isn't always required. Whether Claude Tag answers unprompted depends on where the message is:

- **One-to-one direct message:** yes, where DMs are enabled.
- **A thread Claude Tag is already in:** yes, until someone quiets that thread.
- **A top-level channel message:** sometimes, when Claude Tag judges that it can answer the question or pick up the task.
- **A top-level message in a group DM that includes Claude:** sometimes, the same as in a channel.

For a top-level channel post that must get an answer, tag Claude.